An analytics engineer at a travel booking site renames a column on Monday and learns on Wednesday that the executive dashboard broke and the metric documentation is now wrong. The pieces lived in different places, so nothing warned her.

Anthropic's data team calls its main defense against constantly changing data models and business logic colocation. As described in its June 3, 2026 article "How Anthropic enables self-service data analytics with Claude," nearly all data code lives in a single repo: modeling, the semantic layer (compiled metric and dimension definitions), reference docs and canonical dashboard definitions. CI checks protect integrity across those layers. If a modeling change would break a downstream dashboard or invalidate a documented metric, CI flags it, and the fix ships in the same PR.